Mei, a game developer, builds an editor plugin and plans to hand every connected server a list of the directories open on her machine so the servers know where to work. In the Model Context Protocol (MCP), that list travels through Roots (`roots/list`), which offers informational guidance about which directories or files a server should operate on.

Before adding it, she should know that SEP-2577, created on 2026-04-14, deprecated Roots and pointed to a security cost. Roots exposes information about the client's filesystem to servers. Removing it, the proposal noted, reduces the risk of servers using root information to attempt directory traversal or to access files outside intended boundaries. The proposal also said new implementations SHOULD NOT add support for deprecated features unless needed for backward compatibility with existing counterparts, so Mei's new plugin leaves `ClientCapabilities.roots` undeclared.